A `removed` block with `destroy = false` is how Terraform lets go of a Slack channel without taking it out of Claude Tag. Claude Tag channels are managed through the `anthropic_beta_claude_tag_slack_channel` resource in Anthropic's Terraform provider, which calls the Claude Tag API (beta, Claude Enterprise organizations only). Put the `removed` block where the channel's resource block was, then run `terraform apply`. Terraform stops managing the channel, and the channel stays in Claude Tag.

```hcl
removed {
  from = anthropic_beta_claude_tag_slack_channel.incidents

  lifecycle {
    destroy = false
  }
}
```